Two documents in Anthropic's Claude for Financial Advisors plugin begin the same way: the drift analysis from /portfolio-rebalance-review and the meeting prep doc from /pre-meeting. In the prep doc, the shared opening comes ahead of the numbered sections, such as Client Snapshot and Relationship Signals, and carries no numbering of its own. It consists of the Executive Summary followed by the Data Note.